**Changing the assumed window while keeping proactive compaction in Claude Code**

The simplest case for correcting a context window in Claude Code is a model ID that is unknown to it and free of `[1m]`. A single environment variable is enough there, and Claude Code goes on compacting proactively at the size you declare. If the ID looks like `claude-sonnet-latest`, confirm that you run v2.1.324 or a later Claude Code version, because this behavior requires it. The variable to set, with the window size in tokens, is `CLAUDE_CODE_MAX_CONTEXT_TOKENS`.